Sales staff at a furniture maker complain that their Claude Desktop chat lists are full of conversations from last year. Their office manager sends a quarterly reminder to delete old ones by hand, and few people do it. The company runs Claude Desktop in third-party mode.

The administrator can automate the cleanup with the managed-configuration key `chatSessionRetentionDays`, named "Chat retention period". It deletes chats, with their files, after the given number of days without activity, while projects and memory stay. The value is an integer from 1 to 3,650, and the key is available since version 1.52386.0. Setting it to `90` removes chats idle for 90 days, apart from those the app keeps, such as sessions on screen in the active window.

The key applies only in third-party mode. Unset means no deletion, and an unreadable value deletes nothing. Pinned chats are deleted too, so staff need warning first.